The skill folder is what a user gets from building a skill with Claude in Claude Cowork. A skill is a reusable playbook for a specific kind of work, and its folder contains the `SKILL.md` instructions file plus any assets, references and scripts the skill needs. The folder is ready to install. After installation, the user can find it in their skills.